The AWS client for Claude Platform on AWS was added to the Anthropic Ruby SDK in version 1.40.0, released on 2026-05-11. Five days earlier, version 1.39.0 (2026-05-06) had added AWS SSO (single sign-on) config resolution to the client. For Vertex users, version 1.33.0 added the EU region on 2026-04-10.